**The three parts of a Claude Tag environment**

An environment for Claude Tag (Claude in Slack) customizes the sandbox that channel sessions run in, and it carries three things:

- **Setup script**: a Bash script whose installs, such as a runtime or a database client, are on disk before Claude starts work.
- **Environment variables**: values every session should see, such as a deployment target or a feature flag, entered one pair per line in this form:

```
KEY=value
```

- **Network access level**: the setting for web access that needs no credential.